**Q: Our app runs Claude Haiku 4.5 on both the Claude API and Amazon Bedrock. When structured outputs graduated from beta, did that cover both?**

Only the Claude API. Structured outputs, which guarantee that Claude's responses conform to a schema, left beta on January 29, 2026 on the Claude API for Claude Sonnet 4.5, Claude Opus 4.5, and Claude Haiku 4.5. The feature remained in beta on Amazon Bedrock and Microsoft Foundry at that point. Your model was covered, as Claude Haiku 4.5 support had been added on December 4, 2025. The January release brought expanded schema support, improved grammar compilation latency, and a simpler integration path with no beta header required on the Claude API.